The CrowdStrike Falcon Foundry plugin has Claude follow a sequence of steps once a user describes an app. Claude first breaks the request into capabilities and scaffolds each one with the Foundry CLI. It then delegates implementation to the appropriate skill in the plugin, validates the app's manifest, and deploys to the Falcon console.